A stalled response stream on Vertex or Foundry aborts after 5 minutes of idle time in Claude Code, which prevents it from hanging indefinitely. This default idle timeout was not new in version 2.1.169; that release restored it for those two providers. Anyone who prefers to run without it can opt out by setting `API_FORCE_IDLE_TIMEOUT=0`.